The sharing model of a custom Agent Skill, a reusable bundle of instructions that extends Claude, changes with the surface it lives on.

* **Claude API:** access is workspace-wide, so every member of the workspace can access an uploaded Skill.
* **Claude Code, personal:** the Skill sits in `~/.claude/skills/`.
* **Claude Code, project-based:** the Skill sits in `.claude/skills/`.
* **Claude Code, plugins:** Skills can also be shared through Claude Code plugins.